**Q: Python, Claude in Microsoft Foundry, Entra ID auth. What does the client setup look like?**

Build a token provider with `azure.identity` and hand it to Anthropic's `AnthropicFoundry` client as `azure_ad_token_provider`. The string passed alongside the credential is `https://ai.azure.com/.default`. Microsoft Entra ID authentication must already be enabled on your Foundry resource.

```python
from anthropic import AnthropicFoundry
from azure.identity import DefaultAzureCredential, get_bearer_token_provider

token_provider = get_bearer_token_provider(
    DefaultAzureCredential(), "https://ai.azure.com/.default"
)

client = AnthropicFoundry(
    resource="example-resource",
    azure_ad_token_provider=token_provider,
)

message = client.messages.create(
    model="claude-opus-5-6",
    max_tokens=1024,
    messages=[{"role": "user", "content": "Hello!"}],
)
print(message.content)
```

Swap `example-resource` for your own resource name. The `messages.create` call is an ordinary one. It targets Claude Opus 5.6 under its default deployment name, so if you named your deployment something else, put that name in `model`.